**Q: We invited a Slack guest into a channel and Claude Tag went silent. Is it broken?**

It's working as configured. The setting `How should Claude work in channels with guests`, on a scope's Advanced tab in the Claude Tag admin console (Team and Enterprise plans), defaults to `Restrict`, which means no replies wherever a guest is present. The other two values are `Channel only`, which limits Claude Tag to what's set directly on the channel, and `Full access`, which allows everything the scope gives it, except that workspace search is unavailable while a guest is present. Guests can read Claude Tag's posts under both. Before changing the value, note that it also decides whether Claude Tag answers, with limited access, in Slack Connect channels shared with another company.